**The `crc` scope prefix**

`crc` is the product prefix on granular OAuth scopes for Zoom's Conference Room Connector (CRC). The granular scopes reference in the Zoom plugin (Anthropic's knowledge-work-plugins repository) gives every CRC endpoint two scopes, one ending in `:admin` and one ending in `:master`, as with `crc:read:room:admin` and `crc:read:room:master`. Its CRC endpoints fall into five groups: Account, API Connector, Cisco/Polycom Rooms, Participant and Room Template.